Three pieces let a self-hosted Claude Managed Agents server present a client secret while exchanging an assertion for a model gateway token under `oauth_exchange`. The first is its OAuth client ID, in `inference.credentials.exchange.client_id`, which any use of `exchange.auth` requires. The second is the path of a file containing the secret, in `inference.credentials.exchange.auth.secret_file`. The third is the authentication method for the token endpoint, either `client_secret_post` or `client_secret_basic`, which you set in `inference.credentials.exchange.auth.type`. That method has no default.